**Tab completion for Anthropic's `ant` CLI: does it exist? I switch between zsh, bash, and fish.**

Yes. The Claude API command-line tool ships completion scripts for bash, zsh, fish, and PowerShell. Running `ant @completion` with a shell's name generates the script, and you redirect it to the right location for that shell.

For zsh:

```bash
ant @completion zsh > "${fpath[1]}/_ant"
```

Then restart the shell or run `autoload -U compinit && compinit`.

For bash:

```bash
ant @completion bash > /etc/bash_completion.d/ant
```

For fish:

```bash
ant @completion fish > ~/.config/fish/completions/ant.fish
```